**Q: I assume the "is this a problem" skill in claude-for-legal judges questions against my own company's settings rather than a generic rulebook. Have I got that right?**

You have. The `is-this-a-problem` skill in the product-legal plugin of Anthropic's anthropics/claude-for-legal repository reads the `## Risk calibration` section of this file:

```
~/.claude/plugins/config/claude-for-legal/product-legal/CLAUDE.md
```

That section holds the calibration table, which the plugin builds during its first-run interview by reading ten of your past launch reviews and learning what you block and what you wave through. The skill's instructions are blunt about how central the table is: "The whole point of this skill is pattern-matching against that table." Loading it is the first step, ahead of the triage and the check for traps.